A developer is adding a live progress panel to a website-audit tool. His first draft sends the request to the agent and only then begins listening, and he is not sure that order is right.

For Claude Managed Agents (beta), the sequence is the reverse. A session is a running agent, and events are the messages exchanged with it. Open the event stream, send the user event once the stream is open, then handle events as they arrive. In the Python SDK, with an `Anthropic()` client and an existing `session`:

```python
with client.beta.sessions.events.stream(session.id) as stream:
    client.beta.sessions.events.send(
        session.id,
        events=[{
            "type": "user.message",
            "content": [{"type": "text", "text": "Write a script that counts links in an HTML file"}],
        }],
    )

    for event in stream:
        print(event.type)
        if event.type == "session.status_idle":
            break
```

Both the `send` call and the loop sit inside the `with` block.